A chess-coaching app has two needs: its lead developer wants to inspect a message that Anthropic flagged from her desk today, and next month a container should fetch such messages unattended.

On Claude Platform, both jobs use the beta Safety Cases API, which returns the flagged messages listed in a Safety Case, the record Anthropic sends for review. Both need an access token scoped `flagged_messages:read`, and the place where the read runs decides how to get it.

On her own computer, holding the admin role in the Claude Console organization, she signs in:

```bash
ant auth login --profile flagged-messages --scope flagged_messages:read
```

That makes `flagged-messages` the active profile for every client on the machine, and its token reads only flagged messages.

For the container, she creates a Workload Identity Federation rule in the Claude Console with that scope, matched to one exact workload identity. The rule's service account needs the admin role too.